**`~/.aws/credentials` and the `AnthropicBedrock` clients**

`~/.aws/credentials` is one of the default AWS credential providers that `AnthropicBedrock` can use to authenticate Claude requests on Amazon Bedrock, in Anthropic's Python SDK and in its TypeScript SDK alike. The `AWS_ACCESS_KEY_ID` and `AWS_SECRET_ACCESS_KEY` environment variables are another. With either in place, the constructor needs no access keys.

```python
from anthropic import AnthropicBedrock

client = AnthropicBedrock(aws_region="us-west-2")
```

```typescript
import AnthropicBedrock from "@anthropic-ai/bedrock-sdk";

const client = new AnthropicBedrock({ awsRegion: "us-west-2" });
```